Months ago, Ingrid tried an early-access feature of Claude Code that let plugins run code inside the program. She later set the related environment variable to zero in her shell profile to keep the feature off. After updating, she finds an installed plugin drawing above her prompt again.

The feature is mods, and the variable is `CLAUDE_CODE_ENABLE_FUNCTION_HOOKS`. Claude Code v2.1.287 and later ignores that variable, so a value of `0` doesn't keep mods off, and mods are on by default. Ingrid should remove the variable. To stop one mod, she disables or uninstalls its plugin from the **Installed** tab in `/plugin`. To stop every mod she installed, she sets `"disableAllHooks": true` in `~/.claude/settings.json`, which also stops her settings hooks and custom status line; organization-managed items keep running, and a project settings file can override it.